**Rerun the command, or inspect the stack first?**

Correct role names and a correct external ID depend on running the Enterprise Frontier Safeguards (EFS, in beta) storage setup command unaltered; after an edit, **Test setup** may report that it could not assume the verify role. When the edit was the organization ID, CloudFormation users whose stack name differs from the one in the command don't rerun. They open the successfully deployed stack and check **Created time** under **Stack info** and `BucketName` under **Outputs**, as for a changed `RoleDigest`. Everyone else reruns the **Connect storage** dialog's command, adding what Terraform's message asks for if it stops over the changed ID.